**What is `tool_changes` on a compaction block?**

*We add and remove tools mid-conversation with the Claude beta Messages API. After compaction, the block has a `tool_changes` array. Do I need to rebuild it from my own records?*

Send it back unchanged with the block. A `compaction` block summarizes a range of previous context, and its optional `tool_changes` array records the tool changes of that compacted range as the server returned them. The entries are `tool_addition` and `tool_removal` blocks. Together they take the request's `tools` to the tool set that was in effect at the end of the range.

Your code's job is to round-trip the compaction block from the response into subsequent requests with `tool_changes` intact.